Rafael, a computational biology student, works with protein sequences in one project and single-cell data in another. Database lookups only take him so far, and he wants to bring trained biological models into the analysis he does with Claude.

The ToolUniverse integration offers biological foundation models alongside its databases. ESM provides protein language models, which match his sequence project. TranscriptFormer provides single-cell foundation models, which match the other one. Both belong to the library of 600+ vetted scientific tools that ToolUniverse makes available to Claude.

Rafael downloads the Claude Desktop App and installs the ToolUniverse desktop extension from inside it, since the integration relies on Claude using local connectors through a desktop extension. ToolUniverse acts only as an integration platform for third-party resources and bears no responsibility for their accuracy, completeness, or continued availability.